Not every option in the Zoom Meeting SDK for React Native applies to both iOS and Android. The package is a wrapper around native Meeting SDKs, and the partner-built Zoom plugin's architecture notes (anthropics/knowledge-work-plugins) list platform-specific options among the reasons its layered structure matters. Two such options are named there. The one for iOS is `bundleResPath`, and the one for Android is `logSize`.